**Worked example: an expiry calendar for a Claude Enterprise MCP tunnel on Docker Compose**

Priya installs the tunnel stack for a Claude Enterprise MCP tunnel on a Linux host with Docker Compose and lets the stack's setup component create the certificates. Three credentials can stop traffic, because requests fail as soon as the connect token, the server certificate, or the certificate authority (CA) expires. She gives each one a calendar entry.

| Entry | Job of the credential | Lifetime in her install | Action before expiry |
| --- | --- | --- | --- |
| Server certificate | Tells Anthropic which proxy it is talking to | 90 days | She schedules renewal herself |
| Connect token | Lets the tunnel client connect and receive the tunnel's requests | 180 days | An Owner creates a new token and she swaps it in |
| CA | Signs the server certificate | 5 years | She replaces it, using a new setup token from an Owner |

The first row is the one that depends on her deployment method. A colleague who deploys with Helm has renewal scheduled by the chart. Docker Compose leaves that scheduling to the operator.

The second row reflects a choice. Her Owner selected 180 days from the three lifetimes on offer, which are 90, 180, and 365 days.

The second and third rows both need a request to an Owner, so Priya sets those reminders early enough to ask. For the CA, the request is for a fresh setup token, the credential that lets the setup component manage the tunnel's CAs.

Her calendar applies only because the setup component made the certificates. A team that supplies its own certificates needs no setup token and follows different upkeep.